**The two parts of AI Social Hub by MakeBox, compared**

The Claude marketplace listing for AI Social Hub by MakeBox shows two items under "What's included." They play different roles in a plugin whose overall purpose is to connect an authorized CRM (customer relationship management) location for social planning, contacts, conversations, calendars and deals.

| | AI Social Hub | social-workflow |
|---|---|---|
| Role | The connector | Help for an authorized AI Social Hub & CRM user |
| What the listing says it does | Connects to social.makebox.ai | Helps manage social content, customer conversations, bookings and sales |
| Stated condition | None given in its entry | Applies where the connector exposes those tools |

The AI Social Hub entry is short: it names one destination, social.makebox.ai. The social-workflow entry instead names a type of user and a set of tasks. Its full wording is "Help an authorized AI Social Hub & CRM user manage social content, customer conversations, bookings and sales where the connector exposes those tools."

That final clause ties the second component to the first. The help that social-workflow gives with posts, customer conversations, bookings or sales depends on which tools the connector makes available. Authorization appears on both levels as well: the plugin connects an authorized CRM location, and social-workflow is written for an authorized user.